**Microsoft Foundry and Google Cloud support for message threads**

Microsoft Foundry and Claude Models on Google Cloud (Anthropic managed) both offer message threads, the feature that lets a client send a conversation once and only new messages afterward. On each, threads are used through the Messages API and are in beta. Status and model support match those on the Claude API and Claude Platform on AWS, and the required beta header is `message-threads-2026-08-12`.